Owen manages a real estate office and handed his agents a sheet of ready-made prompts. The agents paste them in faithfully, yet they still treat the assistant like a vending machine, and Owen suspects that a longer sheet will not change much.

Claude Academy's course "AI Fluency: Framework & Foundations" speaks to this gap. One of its key takeaways is that effective collaboration with AI takes two things: practical skills, and a fundamental shift in how people think about working with AI. Technique by itself covers only the first requirement. Owen can have his agents take the course, which focuses on human-AI collaboration and teaches four core competencies called the 4Ds: Delegation, Description, Discernment, and Diligence. They would practice by working directly with Claude or another language model.